Code that injects operator instructions during a Claude API conversation should choose its method up front, by looking at the model ID and the platform. Sending a request and catching an error is the wrong way to detect support. If the combination lacks support, the instruction goes as text in a `<system-reminder>` block in a user turn. Otherwise the code can append a `role: "system"` entry to `messages[]`, which is a mid-conversation system message.